Work on the **Continue with Claude** dialog box (beta) moves through two environments in order. It begins on your test server, where you set up the flow and check the result. Only after that do you move to claude.ai, with your changes deployed to the authorization server behind your connector's listing. From then on, testing and review of sign-up from your connector rely on the OAuth app used by your live server, so open that app's settings in the Claude Console and not those of your test app.